**Questions and answers about Reader Claude in the doc-coauthoring skill**

*What is Reader Claude?*
In Anthropic's doc-coauthoring skill (anthropics/skills GitHub repository), Reader Claude is the fresh Claude instance used in Stage 3, Reader Testing. It has no context bleed from the conversation in which the document was written.

*Why use an instance without the authoring context?*
The skill's stated goal is to verify that the document works for readers. Authors have blind spots, which are things that make sense to them but might confuse others, and the test is meant to catch them.

*When does the test begin?*
It comes after every section is drafted and refined. The skill first has the authoring Claude review the whole document one more time for overall coherence, flow and completeness and offer final suggestions. The user is then asked whether to move to Reader Testing or refine something else.

*What does Reader Claude report when the user runs the test by hand?*
In the manual approach, used when there is no access to sub-agents, each reader question calls for three items. They are the answer itself, whether anything was ambiguous or unclear, and what knowledge or context the doc assumes is already known.

*What is checked when sub-agents do the work?*
Besides putting the predicted reader questions to sub-agents, the authoring Claude invokes a sub-agent to look for ambiguity, false assumptions and contradictions, and summarizes any issues found.

*What happens if that check finds problems?*
The skill has Claude report that Reader Claude struggled with specific issues, list them, state its intention to fix the gaps, and loop back to refinement for the problematic sections.